How much proof is enough before shutting off the old containers? An insurance brokerage's developer has old and new sets running side by side while agents ask Claude for policy quotes, and she wants exact log lines rather than a hunch.

The no-gap Docker Compose change for an MCP tunnel in Claude Enterprise, which brings up a second Compose project before stopping the first, has three checkpoints. All of them concern the new project's logs:

1. After the proxy starts, the `mcp-proxy` log shows `mcp-proxy listening`.
2. After the tunnel client starts, the `tunnel-client` log shows `relay authenticated` and no `at capacity` line.
3. During tool calls from Claude, the `mcp-proxy` log shows `request completed` with status `200` or `202`, and no call fails.

The first project is stopped only after all three pass. On a failure, run `docker compose -p "${NEW:?}" down`, where `NEW` holds the new project's name, and undo or correct the edit immediately.